**Claude Models on Google Cloud (Google managed) and EFS**

Claude Models on Google Cloud (Google managed) uses a separate project for serving end customers, the customers of a company that offers them Enterprise Frontier Safeguards (EFS). This project replaces the external organization called for by the general rule. It isn't tied to one classification: promptable and non-promptable offerings can both be served from it.